**Q: What validation happens before morning-plant-pulse saves the short Operations page?**

In the Claude for Manufacturing plugin, these checks run before anything is written:

- No new numbers: each printed number is a figures row, and the page carries the row id.
- No draft wording.
- The assumed time zone is named when there is no plant profile.
- The safety label, the lockout trigger and the four-sentence cap on the machine decision.
- The order of today's decisions.
- The Month view on the last day equals the full Operations page's month.
- The Provisional label appears in every view a normalization touched.

Any failure means no page is written.